**How do I find out whether dreaming improves my agent's memory without overspending on the experiment?**

Run the first dream on a handful of sessions. A Claude Managed Agents dream (research preview) accepts 1 to 100 past sessions alongside the memory store it reorganizes, and its cost grows roughly linearly with how many sessions you include and how long they are. The recommended approach is a small batch first, with larger batches only after the curation quality satisfies you.

Once the dream is `completed`, review the output store with the Memory Stores API or in the Claude Console, and check the dream's `usage` for the tokens spent. The input store is never modified, so a disappointing result can be deleted or archived. If the output looks good, add more sessions to the next dream.